**Files that open somewhere else**

Working on a small laptop screen, Yevgenia finds that files she opens while a Claude tab has focus land in a different editor group. Picking an old conversation from the sessions list also disturbs her layout, and she would prefer it to open in the group she is using.

Two settings in the Claude Code VS Code extension apply. `claudeCode.lockEditorGroups` (default `true`, v2.1.274 or later) locks the editor groups Claude starts for its tabs, which sends opened files to another group. Turning it off stops the locking of new groups; groups already locked stay locked until she unlocks them.

The second is `claudeCode.openSessionsInActiveGroup` (default `false`, v2.1.335 or later). When it is on and no editor group has Claude tabs, tabs opened from the sessions list use the active group. She changes both by searching VS Code's settings for their full names.